**`Read` output of type `"parts"` (Python Agent SDK)**

`"parts"` is the `Read` tool output type, in the Claude Agent SDK for Python, for a PDF whose pages were extracted as images. `file` contains `filePath`, `originalSize` in bytes, `count` (pages extracted) and `outputDir` (the extraction directory). The optional top-level `firstPage` is the document page number of the first extracted page. The page images themselves are read from the `ToolResultBlock` content.

```python
{
    "type": "parts",
    "file": {
        "filePath": str,
        "originalSize": int,
        "count": int,
        "outputDir": str,
    },
    "firstPage": int | None,
}
```